A technical writer building a Claude Code plugin for her documentation team wanted two things: style guidance that applies when the task calls for it, and a shortcut that writers type by hand. She assumed these would need two different file formats.

One format serves both. The README of the example-plugin in Anthropic's claude-plugins-official repository says that skills, kept in a plugin's `skills/` directory, are the preferred format for model-invoked capabilities and for user-invoked slash commands alike. A skill is created by writing a `SKILL.md` file in a subdirectory, so each skill gets its own folder. The example-plugin follows this pattern for its two skills:

```
skills/example-skill/SKILL.md
skills/example-command/SKILL.md
```

The first is model-invoked and the second is a slash command. The writer made two subdirectories under `skills/`, one for the style guidance and one for the shortcut, each holding a `SKILL.md`.